**I'm new to Claude Code. If I start `/code-review` in the terminal, do I have to sit and wait? I'm also worried it'll eat up my conversation.**

You can keep working. In a terminal session, `/code-review` runs in the background as a subagent, a helper that has a context window of its own. Because the review's work happens in that separate context window, it doesn't fill your conversation. When the review completes, its findings arrive in your conversation. From there, ask Claude to fix what the review found. If you started it with `--fix` or `--comment`, Claude applies or posts the findings as part of the review itself.